**Retained Claude API data and model training**

Retained data, meaning the data Anthropic stores because a Claude API feature necessarily requires storage, is never used for model training without the customer's express permission. This is one of Anthropic's commitments for features that need storage. It sits alongside two others: retaining only what is technically necessary for the feature, and purging that data on the shortest practical time to live.